An office manager at an architecture studio keeps a private directory in Zoom Phone and has asked a freelance developer to keep its entries current automatically: add people, edit entries, remove people and show the full list. The developer needs the OAuth scopes, the permission strings for each call.

The Zoom plugin in Anthropic's knowledge-work-plugins repository lists four Private Directory endpoints in its granular scopes reference. Adding members uses `phone:write:private_directory_member`, updating a member uses `phone:update:private_directory_member`, and removing a member uses `phone:delete:private_directory_member`. Listing members uses a differently named resource, with a `list_` prefix and a plural ending: `phone:read:list_private_directory_members`. All four carry an `:admin` or `:master` suffix:

```
phone:write:private_directory_member:admin
phone:update:private_directory_member:admin
phone:delete:private_directory_member:admin
phone:read:list_private_directory_members:admin
```